**Permanently deleting a widget: steps, and what else goes with it?**

To delete a custom Claude for iOS widget (in beta on Pro, Max, and Ultra):

1. Open the widget in Artifacts.
2. Tap the three-dot menu "···."
3. Tap "Delete."

Read the alert before you go ahead. If it names a scheduled task, that task and its past runs are deleted along with the widget, and chats from those runs can be deleted too. You also lose whatever you entered in the widget.

If you delete the widget's artifact somewhere else, go to Scheduled and delete its task there as well.